# How to declare the wait tool for async tools (Claude Messages API)

Async tools let your application reply to a slow custom tool call with `status: "running"` and send the outcome later. The wait tool is what Claude calls to pause until that outcome arrives. These steps apply to models that support async tools: Claude Opus 4.8 and newer, such as `claude-sonnet-5-6`. The feature needs no beta header of its own.

**1. Add the entry to `tools`.**

```json
{ "type": "wait_20261101", "name": "wait", "max_wait_seconds": 600 }
```

Two values are fixed. Write `wait_20261101` for `type` and `wait` for `name` every time.

**2. Send it from the start.** Include the entry in the conversation's first request and repeat it in each later request that sends `tools`. Introducing it midway alters `tools`. That invalidates the prompt cache, and it can affect earlier thinking blocks.

**3. Choose a ceiling, or omit it.** `max_wait_seconds` is optional. It states the longest duration of a single wait, in whole seconds, and accepts integers from `1` through `86400`. The value `600` above means ten minutes.

**4. Run the timer yourself.** The API passes the `max_wait_seconds` value along to Claude and does nothing more with it. No clock on the API side ends a wait, so your code must apply the limit when it leaves a `wait` call unanswered.

**5. Keep other properties off the entry.** You may add `cache_control`, just as on any tool. The remaining optional tool properties are rejected: putting `strict`, `defer_loading`, `allowed_callers` or `eager_input_streaming` on the wait tool produces a 400 error.